**I want the Claude Managed Agents built-in toolset without web access tools. Do I have to configure all eight tools one by one?**

You only need to list the exceptions. In an `agent_toolset_20260401` entry, `default_config` applies to every tool in the set, and each item in `configs` overrides one specific tool by name. Here is the Python value to pass as `tools` to `client.beta.agents.create`:

```python
tools = [
    {
        "type": "agent_toolset_20260401",
        "default_config": {
            "enabled": True,
            "permission_policy": {"type": "always_allow"},
        },
        "configs": [
            {"name": "web_search", "enabled": False},
            {"name": "web_fetch", "enabled": False},
        ],
    }
]
```

With this setup the tools run under the `always_allow` permission policy, while `web_search` and `web_fetch` are turned off. The Claude Cookbook data analyst agent is configured this way because its analysis is offline.